**A task role is already attached. What else sends calls to Bedrock?**

A host with a task role or pod identity has a credential that a self-hosted Claude Managed Agents server can sign Amazon Bedrock calls with, because the server uses what the AWS SDK's default credential chain turns up. `AWS_PROFILE` or `AWS_ACCESS_KEY_ID` serves the same purpose on a workstation. In the settings file, the minimum is an `inference:` block that sets `region`, for instance to `us-east-1`, together with `provider: bedrock`.